**Brand new here. I just want to see my own Claude API keys and maybe make another one. I found something called "Retrieve API Key" in the Admin API. Is that what I should be using?**

For that goal, go to the API keys page in the Claude Console, where you can view or create your own API keys.

Retrieve API Key (`GET /v1/organizations/api_keys/{api_key_id}`) serves a different purpose. It is an endpoint of Anthropic's Admin API intended for programmatic key management, meaning code that looks up information about a key in an organization by its ID. It requires an Admin API key, retrieves one key per call, and never returns the key's secret value.